Mei-Ling, a platform engineer, wants her code to answer an agent's requests for tool approval. She starts from another callback's reply, which contains an event name and a note of extra context, and changes only the event name.

That reply does not fit the `PermissionRequest` event of the Python Agent SDK (`claude-agent-sdk`), which lets hooks handle permission decisions programmatically. The event's output, returned under `hookSpecificOutput`, has this type:

```python
class PermissionRequestHookSpecificOutput(TypedDict):
    hookEventName: Literal["PermissionRequest"]
    decision: dict[str, Any]
```

`decision` is required and is a dictionary. The type has no `additionalContext` field, so she removes her note and supplies `decision`. This nested field differs from the top-level `decision` of `SyncHookJSONOutput`, which is optional and accepts only the string `"block"`. It also differs from `permissionDecision`, which belongs to `PreToolUse` output.